**Q: Why can't `tool_addition` cover our plugin, which reports a different tool list whenever it reconnects?**

It works by reference. Under the `mid-conversation-tool-changes-2026-07-01` beta on the Claude API, `tool_addition` points at a tool instead of carrying a definition, so it cannot say "the same tool, now with a different description". A connector whose list changes on reconnect has no natural append-only form for that reason. This matters on models with preserved thinking, such as Claude Opus 5.5, where changing the `tools` already sent invalidates earlier `thinking` blocks. If the `inline-tools-2026-09-15` beta is available, send changed definitions by value. Otherwise, freeze each tool's text for the life of the conversation and replay it, which is stale but valid.